**Q: Our MDM profile for Claude Desktop sets only `disableWslSessions`. I assumed that any managed profile overrides all of the users' own values, but an old proxy setting has come back to life. Why?**

That assumption stopped holding with Claude Desktop v18.19841.1 (2026-12-01). The release changed how the app treats MDM (device management) profiles that contain only app-behavior keys, such as `disableWslSessions`. Such a profile now overrides user values only for the keys it sets and for keys that could undo them. In third-party deployments, the same limit applies to overriding server values.

Values outside that scope now apply, and an old proxy is exactly that kind of value. If there is an app-behavior key that you want enforced, add it to the profile.